Editors at a cookbook publisher work with Claude inside Google Docs and in the Chrome browser, and the developer of the team's archive considered writing a browser extension to scrape those exchanges.

The Compliance API's local session endpoints already return them. Local sessions are sessions on users' machines, and transcripts are available for Cowork, Claude Code, Claude Science, Claude for Microsoft 365, Claude in Chrome, and the Claude add-ins for Google Docs, Google Sheets, and Google Slides.

Capture has a condition: it happens while users are signed in with their Claude Enterprise account. The editors need to be using that account for their work to reach the archive. Calls require a Compliance Access Key with the relevant scope and the `anthropic-version` header. Cowork sessions started on claude.ai web or mobile are remote sessions, served by different endpoints.